Grace, a tenant administrator for a large state agency, hears that one team still cannot use the terminal coding tool. She has been opening settings for the whole agency, the team's organization, and its groups one by one, hunting for whichever blocks them.

Claude for Government has a view for this: **Compare config across levels** on the **Config** page. It shows which level turns the **Claude Code** switch off. That switch, under Product availability, can be off at the tenant, organization, or directory group level. While it is off at a level that applies to a user, Claude Code (in early access) exits with a 403 message ending `Claude Code may not be enabled for your organization`.

Having found the level, Grace turns the switch on there, or at the tenant level uses **Reset to default** so that each organization's switch decides. Users then start Claude Code again.